**What to check before shipping a self-disabling widget**

A late-arriving server key, a key that has to be cached across remounts, requests dropped by a custom `postMessage` bridge, and a channel scope changed by a fixed `ui.domain` all fall outside the simplest way of keeping one MCP App widget copy live in Claude. A developer preparing such a widget for production handles each of the four. They are the edge cases of the supersession election, which ranks widget copies by a key from the server and disables the older ones.